# Anthropic.Mcp 1.0.0 in the Anthropic C# SDK

The Anthropic C# SDK lives in the repository anthropics/anthropic-sdk-csharp, and one of its packages is Anthropic.Mcp, whose name refers to MCP, the Model Context Protocol open standard. Version 1.0.0 of Anthropic.Mcp was released on 2026-10-21.

That release had a single feature: it added support for a new API version, 2026-10-21. The API version identifier and the release date of the package are the same string, so the two are easy to confuse. When "2026-10-21" follows the words "API version", it names the version of the API that the package gained support for. When it follows "1.0.0", it is the day on which that package version came out.

Support for the new API version appeared twice in the changelog for 1.0.0, once among the features and once among the breaking changes. A breaking change is one that may oblige existing projects to adjust when they adopt the release. A developer who reads only the feature list would therefore see the addition but miss the warning attached to it.

The release carried exactly two breaking changes. The first was the API version support just described. The second concerned a dependency: with 1.0.0, Anthropic.Mcp began to require the `Anthropic` package at version 13.0.0 or later. The two packages have separate version numbers, with Anthropic.Mcp at 1.0.0 and its `Anthropic` minimum at 13.0.0.